**Linked billing connection: who owns it**

A Linked billing connection is the link between an app and a customer's Claude organization that lets the app bill Claude API requests to that organization. Linked billing is part of Claude Platform OAuth, which is in beta. One person with the Admin or Billing role approves the app, but the resulting connection belongs to the whole organization and not to that individual. If an Admin at Acme approves an app and later leaves the company, the connection stays in place.